**Q: Our PKI team delivered `tls.crt` and `tls.key`, and the CA is already added to the Claude Enterprise MCP tunnel. What's left before the Docker Compose proxy can use them?**

Three steps finish the "Your own server certificate" option, in which you issue the proxy's certificate yourself.

First, check the server certificate, and continue only if it passes. Second, delete the `setup` service from `docker-compose.yaml`, since this option runs no setup component. Third, from the deployment directory, copy the certificate and its key into `data/` with mode 0600 and owner and group 65532:

```bash
sudo install -m 0600 -o 65532 -g 65532 /path/to/tls.crt /path/to/tls.key data/
```

No renewal job runs with this option, so renew the certificate yourself before it expires.